An operations manager with no law license is handling her company's dispute paperwork and is about to send out the list of withheld documents. When the role in the plugin's CLAUDE.md is Non-lawyer, the privilege-log-review skill in Anthropic's claude-for-legal litigation-legal plugin warns before service or designation that over-designation risks sanctions and loss of credibility, under-designation risks waiver, and a misdesignated production may be unrecallable. It asks whether she has reviewed this with an attorney.

If she hasn't, the skill has Claude generate a one-page brief for the attorney. It covers the matter, entry counts, ⚠️ flags and close calls, pattern observations, waiver-doctrine posture by privilege type, what could go wrong, and what to ask. To find a lawyer, it points to the professional regulator's referral service, such as the state bar in the US or the SRA or Bar Standards Board in England & Wales.